`ANTHROPIC_PROFILE` selects a profile by name, and with the `ant` CLI it is part of choosing a workspace for Workload Identity Federation (WIF). When a federation rule covers several workspaces, put `workspace_id` in a federation profile and set `ANTHROPIC_PROFILE` to that profile's name. Elsewhere, supply the `wrkspc_...` ID through the `ANTHROPIC_WORKSPACE_ID` environment variable, or through the `workspace_id` body field on a raw request to `POST /v1/oauth/token`.

```bash
export ANTHROPIC_WORKSPACE_ID="wrkspc_..."
```